**Q: New to this. Could someone give me a curl command to test my external key with the Claude API? I can't work out what JSON to send.**

You don't send any JSON. The Validate External Key call is a POST with no body, and the key's ID goes in the URL:

```bash
curl https://api.anthropic.com/v1/organizations/external_keys/$EXTERNAL_KEY_ID/validate \
    -X POST \
    -H 'Content-Length: 0' \
    -H 'anthropic-version: 2026-10-21' \
    -H "Authorization: Bearer $ANTHROPIC_API_KEY"
```

Set `EXTERNAL_KEY_ID` to the ID of the External Key and `ANTHROPIC_API_KEY` to your key, which is sent as a Bearer token in the `Authorization` header. `Content-Length: 0` marks the empty body. Anthropic then performs an encrypt/decrypt roundtrip against the configured KMS key and waits up to 30 seconds for the result.